Under default settings, Claude Code's OpenTelemetry export leaves out the arguments and parameters passed to tools. Sessions owned by Claude Desktop differ in one respect: their tool events identify Desktop's in-process servers and those servers' tools regardless of the setting. An organization that wants the arguments should plan for backend filtering or redaction, since they can contain sensitive values. Only the configured OTel endpoint receives them, and Anthropic does not. The switch is `OTEL_LOG_TOOL_DETAILS`, set to `1`.